Before signing off on a Claude deployment, an infrastructure lead wants to know where copies of prompts and responses will end up, and who decides access and encryption.

The zero data retention guarantee of Anthropic's Enterprise Frontier Safeguards (EFS), a service for detecting sophisticated misuse, covers both points. The customer brings their own storage and stores their own data. Inputs and outputs are deleted promptly after they are written to that storage, so neither Anthropic nor the cloud provider keeps a copy. This holds once EFS is live with the customer's own bucket.

Control of that data falls to her team. They configure their own access policies, set up their own audit logging, and encrypt safety data with their own keys.